Request bodies sent by an agent in Claude Managed Agents are often built from whatever content that agent is handling, so letting a vaulted secret be substituted there exposes it more widely. Most services don't need that anyway, as they take their API key from a header. For those services, the tighter choice when creating an environment-variable vault credential is header-only substitution, set through `injection_location`:

```json
"injection_location": { "header": true, "body": false }
```